The timing paragraph of Anthropic's Haiku coding prompt tells an executor model such as Claude Haiku 4.5 when to make its first call to the beta advisor tool, which consults a stronger model:

```text
Call advisor BEFORE substantive work -- before writing, before committing to an interpretation, before building on an assumption. If the task requires orientation first (finding files, fetching a source, seeing what's there), do that, then call advisor. Orientation is not substantive work. Writing, editing, and declaring an answer are.
```

The prompt, meant for predominantly coding or write-task workloads, also requests a call when the executor is stuck or is considering a change of approach.